**Q: I've used a few chat widgets before, so let me check my guess. With the Zoom Virtual Agent campaign SDK, I can catch the start of an engagement through an `.on()` call on the SDK object itself, can't I?**

Yes. The Campaign-First example in the partner-built Zoom plugin (anthropics/knowledge-work-plugins on GitHub) subscribes to an event named `engagement_started` using `window.zoomCampaignSdk.on('engagement_started', callback)`. The example makes this subscription inside the `zoomCampaignSdk:ready` handler, after `show()` has been called:

```javascript
window.addEventListener('zoomCampaignSdk:ready', () => {
  window.zoomCampaignSdk.show();
  window.zoomCampaignSdk.on('engagement_started', () => {
    console.log('engagement started');
  });
});
```

Two listener styles are in play here. The ready event is heard through `window.addEventListener`, while `engagement_started` goes through the SDK's own `on` method. The sample callback only logs a message to the console.